The `/client-comms-log` skill in Anthropic's legal-clinic plugin, published in the anthropics/claude-for-legal repository, puts a confirmation step ahead of every new log entry. It instructs Claude to display the formatted entry to the user and ask for confirmation before writing anything to the case's log. The skill gives its reason in one line: "Clinic records should be reviewed before they're written, not after."